**Q: I'm chasing a "Meeting does not exist" error in the Zoom Meeting SDK for Web. The meeting ID the API returns is the same thing as the meeting number shown in the client, correct?**

Correct. The Zoom plugin's error reference, in Anthropic's knowledge-work-plugins repository, notes that the Meeting ID from the API and the Meeting Number shown in the client are the same.

"Meeting does not exist" comes under two codes, 3001 and the alternate 3610, and both are handled the same way. The reference lists three common causes: a typo in the meeting number, a meeting that was deleted, and confusion between Meeting ID and Meeting Number. As you already have the last point right, verify the number for typos and confirm that the meeting hasn't been deleted.